`read:org_audit` is a scope on Claude Platform whose keys can read Safety Cases and Safety Notices where the beta Safety Cases API is available. Two limits apply: the key sees only its own organization's records, and only if that organization has a parent organization. Flagged messages follow different rules. In some organizations, keys with `read:org_audit` can read them, as can keys with `read:compliance_user_data`, and some of these keys reach the flagged messages of every organization under their parent organization.